**The 1-hour prompt cache for long commands**

The 1-hour cache is the prompt caching option that Anthropic recommends for Claude Opus 5.6 agents whose prompt cache expires during long commands or tests. It applies to applications that call the Claude API directly. If your agent runs a lengthy test suite and the cache has lapsed by the time the command finishes, switch to the 1-hour cache.